Despite its generic name, `unknown_error` on a run of a Claude Managed Agents (beta) scheduled deployment can point to a retired model. When the deployment's agent version, its advisor, or an agent that it lists uses one, the next scheduled trigger records a run with `error.type: "unknown_error"` and pauses the deployment. Claude Platform on AWS behaves differently. There the deployment remains active, and every scheduled trigger records a `session_creation_rejected_error` run until the agent is updated and the deployment is moved to the agent's latest version.